Cache writes and cache reads are billed separately when prompt caching is used with Claude Opus 5.5. A 5-minute cache write costs $5 per million tokens (MTok), and a 1-hour cache write costs $8 / MTok. A cache read costs $0.20 / MTok, which is 5% of this model's $4 base input price; other models have their own read rates. The minimum cacheable prompt length is 512 tokens.